**Four mistaken beliefs about Google Cloud and Claude API federation**

Workload Identity Federation (WIF) is the mechanism by which a Google Cloud workload presents an identity token and receives a short-lived Claude API access token. Each belief below leads to wasted or misdirected setup.

**"Anything on Google Cloud that uses Claude needs WIF."** Users of Claude Models on Google Cloud (Anthropic managed) sign in with Google Cloud credentials and need none of the federation setup. WIF for Google Cloud is meant for workloads whose requests go to the Claude API.

**"Token validation needs extra Google Cloud configuration."** Anthropic checks Google-signed tokens on its own. Their issuer is `https://accounts.google.com`, and standard OpenID Connect (OIDC) discovery against that issuer is enough, so no additional Google Cloud settings are involved.

**"Whichever service account the VM already has will do."** The prerequisite is a user-managed Google service account attached to the workload. The Compute Engine default service account is explicitly excluded.

**"A GKE pod must be bound to a Google service account."** On Google Kubernetes Engine (GKE), that binding is one of two options. With it, the pod gets tokens from the `https://accounts.google.com` issuer. Without it, the pod can mount a projected `serviceAccountToken` volume and rely on the cluster's own OIDC issuer:

```text
https://container.googleapis.com/v1/projects/PROJECT/locations/REGION/clusters/CLUSTER
```

This second option uses an issuer specific to one cluster and follows the WIF with Kubernetes pattern instead of the Google Cloud one.